**Can I pull 5,000 compliance groups in one request?**

*I was planning to set `limit=5000` on the Claude API's `/v1/compliance/groups` call so that I could skip pagination altogether. Is that OK?*

No, 5000 is outside the allowed range. On `GET /v1/compliance/groups`, the `limit` query parameter sets the maximum number of results returned, and it accepts values from 1 to 1000. When you omit it, the default is 500. The largest page you can ask for looks like this:

```bash
curl "https://api.anthropic.com/v1/compliance/groups?limit=1000" \
    -H 'anthropic-version: 2026-10-21' \
    -H "Authorization: Bearer $ANTHROPIC_COMPLIANCE_API_KEY"
```

For anything beyond 1000 groups you have to paginate. When `has_more` is true, send the response's `next_page` token as the `page` parameter of the next request.